**Typing captions by hand into a Zoom meeting on Windows**

To put hand-typed caption text in front of meeting participants, a Windows Meeting SDK app needs a user who holds the closed caption (CC) privilege. Sending does not work without that assignment, and the Zoom plugin's captions guide in anthropics/knowledge-work-plugins reports the result `SDKERR_NO_PERMISSION` with the message "No permission to send captions". The method that does the sending is `SendClosedCaption` on `IClosedCaptionController`, held here in the pointer `g_captionController`, with `captionText` as a `const wchar_t*`.

```cpp
SDKError err = g_captionController->SendClosedCaption(captionText);
if (err == SDKERR_NO_PERMISSION) {
    std::cerr << "No permission to send captions" << std::endl;
}
```